An engineer at a translation agency attaches a large batch of documents to an agent session. Her review screen shows fifty rows at a time, so she fetches the whole list and throws most of it away in her own code.

The beta List Session Resources endpoint of the Claude API (`GET /v1/sessions/{session_id}/resources`, part of Managed Agents) can cap the response for her. Its optional query parameter `limit` is an int32 number that sets the maximum number of resources per page, and the highest allowed value is 1000.

```bash
curl "https://api.anthropic.com/v1/sessions/$SESSION_ID/resources?limit=50" \
    -H 'anthropic-version: 2026-10-21' \
    -H 'anthropic-beta: managed-agents-2026-04-01' \
    -H "Authorization: Bearer $ANTHROPIC_API_KEY"
```

Leaving `limit` out has a different effect: the endpoint then returns all of the session's resources, which is why she was receiving everything.